**Highlighting cited paragraphs: is the end index inclusive?**

*My UI highlights one paragraph too many. Each paragraph is a text block in a `search_result` sent to the Claude Messages API.*

The end is exclusive, which explains your extra paragraph. A `search_result_location` citation marks a range in the search result's `content` array: `start_block_index` is the 0-based position of the first cited block, and `end_block_index` points one past the last. The end value is always greater than the start. Citing only the first block yields `start_block_index` 0 and `end_block_index` 1. Citing only the second yields 1 and 2. Highlight from the start index up to, but not including, the end index, as the slice `content[start_block_index:end_block_index]` does.